An architecture studio's backup script downloads drawings and spreadsheets from claude.ai chats. Its author routes each download by the first characters of the file's ID, until she notices that files Claude created can start with `claude_gen_file_` or with `claude_file_`.

With the Compliance API for Claude Enterprise, she should choose the endpoint by where the ID came from and treat the ID as an opaque string. An ID from a message's `files` array, or the ID of a `project_file` attachment, goes to Download file content for the content or to Get file metadata for metadata only.

The `generated_files` array holds files that the assistant created through tool use. An ID from it goes to Download a Claude-generated file or to Get generated-file metadata. These two endpoints accept every ID in that array, so her script only needs to record each ID's origin alongside the ID.